`office_metrics` is an object on every row that the Claude API's Get Skill Usage endpoint (`GET /v1/organizations/analytics/skills`) returns. It reports Office Agent activity for one skill on a given day and divides that activity among four Office products: `excel`, `outlook`, `powerpoint` and `word`. The endpoint is available to organizations on a Claude Enterprise plan and needs an API key with the `read:analytics` scope.

```json
"office_metrics": {
  "excel": { "distinct_session_skill_used_count": 0 },
  "outlook": { "distinct_session_skill_used_count": 0 },
  "powerpoint": { "distinct_session_skill_used_count": 0 },
  "word": { "distinct_session_skill_used_count": 0 }
}
```